**Surely a long Python script in my Agent Skill eats as much context as a Markdown file of the same length once Claude uses it?**

It doesn't, because the two are used differently. Both belong to Level 3+, the bundled files of an Agent Skill, and both cost zero tokens while they sit untouched on the filesystem. The difference appears on access. A reference file is read, so its contents load into the context window at that point. A script is run through bash, so the only thing entering context is what it outputs.

For a Skill holding `REFERENCE.md` and `scripts/fill_form.py`, reading the first brings its text into context, while running the second brings in just the script's output, however long the script is.